"Business teams want their tool by end of day, then R&D tells them it takes three months." That is how Amitay Gilboa summed up the wait for internal tools such as marketing dashboards, lead management systems for sales and workflow automation for operations. Requests like these join the development backlog, and by the account in Anthropic's customer story, most teams end up with spreadsheet workarounds or no tool at all. Gilboa is CEO of Spring.new, a Claude-based app-building platform aimed at this backlog.